**The `csv_to_json.py` prompt for comparing Claude Code effort levels**

The `csv_to_json.py` prompt is the fixed task pasted into every run of the Claude Code effort comparison, at low, default and max effort alike. It asks for a CSV-to-JSON converter saved in the current folder and tested on a three-row file with the columns name, team and start_date:

```text
Write a script that converts a CSV file to JSON. Save it as csv_to_json.py in this folder. Test it on this CSV, saved as sample.csv:
name,team,start_date
Priya,Payments,2024-03-18
Marcus,Platform,2023-11-02
Lena,Support,2025-01-27
```